**I assumed I could ask for `page=2`, `page=3` and so on when listing a skill's versions. Is that how it works?**

The `page` parameter takes a token, not a page number. Each response from the Claude API's beta List Skill Versions endpoint (`GET /v1/skills/{skill_id}/versions`) includes a `next_page` field. Copy that value into the optional `page` query parameter of the following request to get the next batch:

```bash
curl "https://api.anthropic.com/v1/skills/$SKILL_ID/versions?page=$NEXT_PAGE" \
    -H 'anthropic-version: 2026-10-21' \
    -H "Authorization: Bearer $ANTHROPIC_API_KEY"
```

Here `NEXT_PAGE` holds the token from the previous response. Leave `page` off the first request, since there is no earlier token yet. Keep looping until `next_page` comes back as `null`, which means no more results are available.